Vega, whose agentic cyber defense platform uses Claude as a reasoning engine, stood up a dedicated control plane in Frankfurt in under three weeks. The deployment ran Amazon Bedrock's EU-hosted Claude models. Vega built it when one of its customers needed EU data residency for GDPR, as recounted in the Claude customer case study on the company.